**Decision guide: which MCP role carries which privilege**

People contributing to the Model Context Protocol (MCP) project often know what they want to do before they know which role allows it. SEP-2148 (MCP Contributor Ladder, created 2026-01-15) defines six roles: Contributor, Member, Maintainer, Core Maintainer, Lead Maintainer and, on a parallel track, Community Moderator. This guide covers the five roles beyond Contributor, as accepted in that SEP.

**To triage issues or qualify to lead a Working Group or Interest Group,** aim for Member. This established, active contributor receives GitHub organization membership and triage rights, after at least 2-3 months of meaningful contributions.

**To merge changes and take part in releases,** the role is Maintainer, an area steward with operational responsibility. It requires 6+ months as a Member at minimum.

**To enforce the code of conduct and look after community health,** look at Community Moderator. Moderators hold moderation rights on community platforms and handle incidents. The role needs Member status plus an appointment.

**To hold final decision authority and participate in governance,** the role is Core Maintainer, which provides technical leadership and protocol stewardship. It comes by invitation after sustained contribution as a Maintainer.

**To exercise a veto or appoint Core Maintainers,** a person must be Lead Maintainer, the ultimate project authority, who also has every Core Maintainer privilege. This role is reserved for project founders and changes hands by succession only, so it is not a goal that contribution time alone can reach.